Hannah runs a market-research tool in which a single question can send Claude looking through many web pages. She worries about paying tokens for piles of text that have nothing to do with what the client asked.

Dynamic filtering, part of the web search tool in the Messages API, addresses this. Claude runs code that filters the search results, so only the relevant content reaches the context window, the text Claude works from while answering. The result is fewer tokens used on search-heavy requests like Hannah's.

To get it, she uses a Claude 4.6 or later model and sets the `type` of her `web_search` entry to `web_search_20260209` or a later version. With that pairing, dynamic filtering is on by default. The saving she is after concerns tokens; each search is still billed on top of what she pays for tokens.